Two parts of a farm-equipment marketplace need more than Claude's parsed reply. A relay wants the untouched HTTP body for its own processing, and a listing editor wants the message plus the headers. Neither has to drop down to hand-written `fetch()` calls.

Most methods in the Anthropic TypeScript SDK return an `APIPromise`, a promise with two extra methods. `.asResponse()` fits the relay: it returns the raw `fetch()` `Response` as soon as a successful response's headers arrive and leaves the body unread for custom parsing or streaming logic. `.withResponse()` fits the editor, returning parsed data together with the raw `Response`.

```typescript
const params: Anthropic.MessageCreateParams = {
  max_tokens: 1024,
  messages: [{ role: "user", content: "Describe this tractor." }],
  model: "claude-opus-5-6"
};
const response = await client.messages.create(params).asResponse();
```

When the status is an error, either method throws an `APIError`.